**We opened web fetch to every site, and sometimes Claude asks before loading a page and sometimes it doesn't. What's the rule?**

It depends on where the page came from and on the approval mode. In Claude Desktop on 3P (third-party deployments), an `allowedEgressHosts` entry of `{"host": "*", "tools": ["WebFetch"]}` lets web fetch in tasks and chats open any public page. Claude asks first when the user did not name the page, no search found it, and no page of the same site linked to it.

In **Auto**, a safety check judges such a page instead. In **Skip all approvals**, nobody is asked. Pages of a host that another entry in the list names open without a question.